The auto mode permission classifier can receive a brief remark from a hook about how a tool call turned out. Three rules apply in the TypeScript Agent SDK. Every hook answering one call draws on a common limit of 2000 characters. Only a synchronous response has its remark honored. Untrusted output from the tool must stay out of the text. The remark travels in `classifierContext`, a field of the `PostToolUse` hook's `hookSpecificOutput`.

```typescript
{
  hookSpecificOutput: {
    hookEventName: "PostToolUse",
    classifierContext: "Short note about the result"
  }
}
```